CodeRabbit's Claude-powered platform provides senior developer-level insights, and Anthropic's case study says these bridge knowledge gaps between junior and senior developers while making code reviews more educational and accessible. Aravind Putrevu, CodeRabbit's Developer Relations Lead, made a related point about Claude itself: "Its contextual explanations accelerate developer learning while proactively identifying security vulnerabilities."